An analyst's ticket reached Fatima, an endpoint administrator, with a short complaint: analyses had stopped working on a Windows laptop after the security software flagged something. Her first idea was to comb through the quarantine logs and guess which folder mattered.

With the Claude Science desktop app on Windows, the error message is the quicker place to look. The app runs analysis code in a local sandbox, started by a sandbox launcher that ships inside the app. If security software holds that launcher, or quarantines files in an analysis environment, Claude Science names the affected folder in its error message. Fatima could ask the analyst for the message and add an exclusion for that folder in the security software. This applies to the standalone app, whose access ended on December 16, 2026 (January 8, 2027 for Enterprise). Claude Science is now in Claude.